An environment variable credential in a vault can get a new value through the Claude API, but not a new `secret_name`, which is fixed. The replacement secret can be 1 to 4096 characters long and can't contain control characters. The same update can change where the secret is injected and which networking scope applies.

```json
{
  "auth": {
    "type": "environment_variable",
    "secret_value": "ROTATED_SECRET",
    "injection_location": {"header": true}
  }
}
```

The editable fields are `secret_value`, `injection_location` and `networking`, in the `"environment_variable"` form of `auth` on the beta Update a Credential endpoint.